A Zoom Video SDK frontend has to fetch its signature, the authorization JWT, from a backend endpoint without running into CORS issues. One way is to have the page request a relative URL on its own origin:

```javascript
const response = await fetch('/api/signature', { ... });
```

Nginx then passes requests under `/api/` to the backend, where `YOUR_BACKEND_HOST` stands for the real host:

```nginx
location /api/ {
    proxy_pass http://YOUR_BACKEND_HOST:3005/api/;
    proxy_http_version 1.1;
    proxy_set_header Host $host;
}
```

The Zoom plugin's `build-zoom-video-sdk-app` skill calls this arrangement the same-origin proxy and marks it as the recommended option.